**Decision guide: hand a task to AI, or verify it?**

The "AI capabilities and limitations" lesson in Claude Academy's AI Fluency for K-12 Educators course closes with a reflection that asks for two answers: one task you will hand off to AI, and one task you will verify. The choice is meant to rest on an understanding of how AI works, from its training data to its tendency to sound confident when wrong.

Begin by setting tone aside. Generative AI learns from massive amounts of text and is refined to follow instructions. The result can talk about nearly any subject, and it can sound just as sure when it is mistaken, so confidence does not tell you which list a task belongs on.

Next, compare the task with the four current limitations of generative AI:

- **Knowledge cutoff dates.** Does the answer depend on recent information, such as a newly revised standard?
- **Potential for hallucinations.** Does the output name specific books, videos or curricula that might not exist?
- **Context window constraints.** Could this limit affect the work?
- **Challenges with complex reasoning.** Does the task call for more than restating a fact?

A yes to any of these questions makes the task a good candidate for the one you verify.

Finally, consider what the task needs from you. The most effective applications of generative AI combine human and AI strengths. People supply the critical thinking, judgment, creativity and ethical oversight that AI can't, so those parts of the work stay with the educator.